# Code review: a script that lists Managed Agents sessions on Amazon Bedrock

A teammate submitted this shell draft for the beta List Sessions endpoint:

```bash
curl https://bedrock.$AWS_REGION.amazonaws.com/anthropic/v1/sessions \
    --aws-sigv4 'aws:amz:$AWS_REGION:bedrock' \
    --user "$AWS_ACCESS_KEY_ID:$AWS_SECRET_ACCESS_KEY"
```

**Comment 1: quoting.** AWS Signature Version 4 is the signing method that Anthropic's example uses, and `bedrock` is the right service name at the end of the string. The single quotes stop the shell from expanding the region variable, though. Write `--aws-sigv4 "aws:amz:$AWS_REGION:bedrock"` with double quotes. The `--user` line, which joins access key ID and secret access key with a colon, is already correct.

**Comment 2: session token.** The draft never sends `$AWS_SESSION_TOKEN`. The reference call passes it as a header alongside the key pair:

```bash
-H "x-amz-security-token: $AWS_SESSION_TOKEN"
```

**Comment 3: Anthropic headers.** The endpoint lists `anthropic-version` and `anthropic-beta` as optional headers, and its example call sends both. Add them to match:

```bash
-H 'anthropic-version: 2026-10-21' \
-H 'anthropic-beta: managed-agents-2026-04-01'
```

Single quotes are fine on these two lines because they contain no variables.

**Comment 4: pagination.** The draft makes one request and stops. A 200 response wraps the sessions in a `data` array and adds the cursors `next_page` and `prev_page`, each starting with `page_`. One page holds at most 100 sessions. To see all of them, the script should send the `next_page` value back as the `page` query parameter and repeat until `next_page` is null or omitted. The cursor is opaque, so pass it along unchanged.